A team that sells a code-migration tool for online shops found a table of coding scores in Claude Platform's cost-and-intelligence guidance and wants to know whether the numbers resemble its own work. The figures come from Anthropic's internal agentic-coding benchmark, a set of 370 repository tasks. Each task is graded by the tests that belong to the repository itself. The API figures were produced by a plain API agent whose output was capped at 128,000 tokens.

Those conditions tell the team how far the numbers carry. If its migrations are repository changes judged by a test suite, the benchmark has a similar shape. To compare Claude models on its own work under matching conditions, the team can run a plain agent loop with a 128,000-token output cap and let each repository's tests decide pass or fail.